**Sharing options for classic Claude projects on Team and Enterprise**

Classic Claude projects on Team and Enterprise plans have three sharing options. Individual sharing adds specific team members by email. Bulk sharing adds multiple users at once using email lists. Organization-wide sharing makes a project available to everyone in the organization, either when the project is created or afterward, including a project that was previously private. If an Owner or Primary Owner disables public projects, organization-wide sharing is disabled both at creation and afterward.